An agent on the Claude Agent SDK may not want Claude Code's prompts to update the task list, its notes about files changed on disk, or its list of skills. One switch removes all three, at a cost: `@` file mentions then go out as plain text without being expanded into the files' content. Claude continues to receive background task notifications and the list of available subagents. The switch is the environment variable `CLAUDE_CODE_DISABLE_ATTACHMENTS=1`.